When nobody in a Claude Platform organization can create a workspace that keeps Sealed Safety Data (prompts, responses and model reasoning in Anthropic's encrypted format), one cause is a requirement for a resource that is missing. That block occurs if the organization's **Policy for new workspaces** demands a customer-managed key that hasn't been registered or a bucket that hasn't been added. To avoid it in the Enterprise Frontier Safeguards beta, set up the key or bucket first and require it afterward.